# Worked example: who pays for Claude Code requests sent through an LLM gateway

Priya has a claude.ai subscription, and her login is saved in Claude Code. Her company runs an LLM gateway, a service that forwards model requests to a provider. This gateway routes to Amazon Bedrock or to Anthropic, depending on its configuration.

**Stage 1: she sets the base URL.**

```bash
export ANTHROPIC_BASE_URL="https://gateway.example.com"
```

`ANTHROPIC_BASE_URL` tells Claude Code to send requests to the gateway. Priya has no gateway credential yet and has not used company sign-in. Her requests travel through the gateway, but the saved claude.ai login still authenticates them, so her subscription's billing and usage limits govern this traffic.

**Stage 2: she activates a gateway credential.** The company issues her one, and she supplies it through `apiKeyHelper`. A gateway credential variable would have the same effect. Her claude.ai login is not deleted. It stays saved on her machine, and Claude Code does not send it with the requests that now carry the gateway credential.

**Stage 3: the bill is worked out.** Traffic in stage 2 is priced per token and charged to whoever owns the credential that the gateway forwards.

| Credential the gateway forwards | Account billed |
| --- | --- |
| The company's Anthropic credential | Its Anthropic Console account |
| The company's Amazon Bedrock credential | Its Amazon Bedrock account |

The same rule would send the charge to the company's Google Cloud's Agent Platform or Microsoft Foundry account if the gateway routed to one of those. The base URL was identical in stages 1 and 2, and the active credential determined who paid.